**Who writes up the call and fills the tracker?**

After a project or customer call, somebody usually has to record what was decided, list the action items and copy them into the tracker. A team whose call recorder posts transcripts in a project channel can hand that work to Claude Tag. With the tracker connected to the channel, Claude produces three results from a transcript: decisions and action items in the thread under the transcript post, tickets filed in the tracker, and the notes published as a page.